An on-call engineer is reading outbound request logs from a service he didn't write. The service talks to Claude through Google Cloud, and he needs to work out which of Google Cloud's two Claude offerings it uses. The logged addresses are all he has.

The request URL is enough to recognize Claude on Google Cloud (Google managed), the service in which Google operates the Claude models. Two things mark it. The host is an Agent Platform host, Agent Platform being the part of Google Cloud formerly called Vertex AI. And the URL path contains this pattern:

```
.../publishers/anthropic/models/{model}
```

Here `{model}` stands for the model being called. If the logged requests go to an Agent Platform host with that path, he is looking at Google managed, as opposed to the Anthropic managed service, where Anthropic operates the Claude API.